Mode `0400`, owner `65532` and group `65532` are what a new MCP tunnel connect token is written with on Docker Compose, when a Claude Enterprise install is corrected to point at the right tunnel. The token is piped to `sudo install`, in the deployment directory:

```bash
(
  sudo -v && printf 'Connect token: ' && read -rs TOKEN; echo
  [ -n "$TOKEN" ] && printf %s "$TOKEN" |
    sudo install -m 0400 -o 65532 -g 65532 /dev/stdin data/connect-token &&
    sudo ls -l data/connect-token
)
```

A nonzero size and the present time in the `ls -l` output are the expected result for the destination file, `data/connect-token`.